Kwame inherited the automated rules at a recruiting agency from an administrator who left last spring. Nobody can say which rules exist, two seem to run in the wrong order, and the owner wants a new rule that gives recruiters a follow-up task.

The agency runs on Zoho CRM, and the Zoho CRM connector for Claude includes a workflow automation capability. According to its Claude marketplace listing, Claude can create, update, and list workflow rules, reorder their sequence, manage task actions, and review workflow configuration. Kwame could begin by asking Claude to list the existing workflow rules and review how they are configured. He could then have it reorder the two that are out of sequence, update any that need changes, and create the new rule along with its task action.